An engineering manager learns that a handy automation built by one colleague is now relied on by three other teams, and only its creator knows how to run it. He wants a way to decide when a personal tool should become a shared one.

Joe Tustin, Cyera's Principal Technologist for Applied AI, floated an idea for this in a Q&A on claude.com about the company's use of Claude Cowork. He said there may need to be a "graduation process" for agents, taking them from an agent one person uses to something the whole business can use without that person's help.

Tustin offered it as a suggestion, and he described how it would work in one sentence: "Graduation is an earned process that uses traditional software engineering gates to make sure agents last."